# Four mistaken beliefs about EFS approval through a software vendor

Companies that use Claude inside a vendor's product can apply to Anthropic from the vendor's link to the Verification Portal, Anthropic's site for applying to programs. Approval can bring a data retention exemption, under which models that require data retention run under the vendor's legacy zero data retention (Legacy ZDR). It can also bring Enterprise Frontier Safeguards (EFS, in beta), if the vendor supports it.

**"The exemption starts when the approval email arrives."** It starts once the vendor moves the company's requests. Let the vendor know about the approval, and ask when the move is complete. The vendor must also have Legacy ZDR and have finished its own steps with Anthropic.

**"Approved means we can accept the EFS terms."** Only **Approved** with **Finish setup** leads straight to setup. **You're approved** with **Set up organizations** means the terms aren't open to the company. **Setup isn't open for this organization yet** means this particular organization can't accept them. For EFS, both cases go through **Contact support**.

**"Any 'not eligible yet' wording is a rejection."** A message like that at submission, in place of **In review**, means the portal never sent the application, so there is no decision to wait for. The status **Not eligible yet** is different: Anthropic didn't approve the application, or an approval has ended.

**"Calling Anthropic directly needs a second application."** The approval obtained through the vendor's link also covers requests that the company sends to Anthropic itself. Those requests have their own setup, the Finish setup steps on the main EFS apply page.